**I'm writing a parser for browser tool calls in Messages API responses. Can one handler cover them, or does each tool's block look different?**

One shape is shared. In the Claude Messages API, `BrowserReadNetworkToolUseBlock`, `BrowserReadPageToolUseBlock`, `BrowserRightClickToolUseBlock` and `BrowserScreenshotToolUseBlock` all have the same six fields:

- `type` is `"tool_use"`.
- `id` is a string matching `^[a-zA-Z0-9_-]+$`.
- `caller` says which party invoked the call.
- `input` is specific to the tool.
- `name` is `"read_network"`, `"read_page"`, `"right_click"` or `"screenshot"`, respectively.
- `toolset_name` is `"browser"`.

A parser can read the common fields once and then branch on `name` to interpret `input`, for example as `BrowserReadPageInput` when the name is `"read_page"`.